**Briefing: "Automate the tedium" in The Claude Code guide for startups**

**Document.** "The Claude Code guide for startups" was written by Michael Segner and is dated August 20, 2026. From interviews with more than a dozen fast-growing startups, it drew five operating principles for shipping with Claude Code. It said these companies were "shipping like organizations ten times their size."

**Principle.** "Automate the tedium" is the second of the five. The guide summarizes it this way: "Agents own the mechanical 80% of the lifecycle so engineers spend their time on the cases that actually need judgment."

**Findings.** Two patterns stood out in the interviewed startups. AI was more tightly integrated across the stages of their software development lifecycle (SDLC) than at other companies, and they had more purpose-built agents designed to take recurring tasks end-to-end.

**A founder's view.** Shachar Hirshberg, co-founder and CEO of Artemis Security, contrasted two efforts: "Everyone's racing to build AI products. Far fewer are rebuilding how their company actually runs. The second one is the bigger unlock." He said Artemis Security runs as an AI-native company, not one that happens to use AI, and that this raises its velocity and allows it to help customers stop attacks at machine speed.

**Related practice.** Specialized agents also appear under the guide's first principle, "Everyone ships." There Jack O'Hara, founder and CEO of Translucent, said his engineers use Claude Code to spin up an in-house marketplace of specialized internal agents. The agents are organized by role, so that engineering, delivery and sales each receive tools built for how they actually work.